Three time figures govern the Claude Message Batches API, the service that processes Messages API requests asynchronously. The typical figure is 1 hour, within which most batches complete. The upper bound on processing is 24 hours. The retention figure is 29 days, during which results remain available. Those 29 days are counted from the creation of the batch and not from the moment its processing ended.